In a multi-turn Claude API conversation, thinking from earlier assistant turns can go on occupying the context window as ordinary input. That is the default for Opus models from Claude Opus 4.5 onward, Sonnet models from Claude Sonnet 4.6 onward, and Claude Haiku 5.5. It also holds for Claude Fable 5, Claude Fable 5.1, Claude Fable 5.2, Claude Mythos Preview, Claude Mythos 5, Claude Mythos 5.1, and Claude Mythos 5.2. These are the models on which the API keeps previous thinking blocks.